Whether someone is infringing a user's trademark, copyright, patent or trade secret is a question that the IP Legal plugin in the Claude marketplace can triage. The result is a flag list that sets out the factors cutting each way; it does not amount to a finding of infringement. All four kinds of intellectual property are handled by the same skill, `infringement-triage`.